**I paste the same block of house guidelines into every conversation with my agent. Isn't a skill just that prompt under another name?**

They do different jobs. In Claude Managed Agents (beta), a prompt is a conversation-level instruction, suited to a one-off task. A skill is a reusable, filesystem-based resource containing workflows, context, and best practices, and it loads on demand.

Your situation is the one skills address: they remove the need to provide the same guidance again and again across multiple conversations. Put the house guidelines in a skill, make it available to the agent, and the agent uses it automatically when the task makes it relevant. Prompts remain the place for instructions that apply to just one task, such as what you want done in this particular conversation.